# Lecture notes: one round trip of a tool call

**Stage 1: the request arrives.** A Messages API request carries tool definitions in `tools`. The presence of that parameter causes the Claude API to build a special system prompt, so the developer does not write tool instructions by hand. Its first sentence is "In this environment you have access to a set of tools you can use to answer the user's question." After that come the formatting instructions, the tool definitions in JSON Schema, the system prompt the developer supplied, and finally the tool configuration.

**Stage 2: the prompt sets rules for parameter values.** It tells the model to give strings and scalars as is and to write lists and objects in JSON format. It notes that spaces in string values are not stripped. It also says that the output is not expected to be valid XML and that regular expressions parse it.

**Stage 3: the application answers.** In the Messages API, the result of running the tool goes back in a `tool_result` block. Managed Agents differs at both ends: the tool is declared on the agent with `type` `"custom"`, and the call shows up as an `agent.custom_tool_use` event.

**Stage 4: the result occupies context.** Consider a tool that looks up a museum exhibit. A lean result carries a slug such as `bronze-age-boats`, the gallery and the opening hours. A bloated one adds internal row references and columns unrelated to the visitor's question. Bloated responses waste context and make the relevant parts harder to extract. The guideline is to return semantic, stable identifiers such as slugs or UUIDs in place of opaque internal references, and only the fields needed for the next step.